# How to Invoke the feature-dev Agents Yourself

For a new feature, Anthropic's Feature Development Plugin recommends the full workflow, which guides you through all 7 phases:

```bash
/feature-dev Add rate limiting to API endpoints
```

That workflow triggers `code-explorer` in Phase 2, `code-architect` in Phase 4 and `code-reviewer` in Phase 6. You can also call any of these three agents manually with a natural-language request.

**To explore a feature,** ask for the agent that traces execution paths:

```
"Launch code-explorer to trace how authentication works"
```

Its output consists of entry points with file:line references, a step-by-step execution flow, key components and their responsibilities, architecture insights, and a list of essential files to read.

**To design an architecture,** ask for the agent that writes implementation blueprints:

```
"Launch code-architect to design the caching layer"
```

It returns the patterns and conventions it found, an architecture decision with rationale, a complete component design, an implementation map with specific files, and a build sequence with phases.

**To review code after writing it,** ask for the reviewer:

```
"Launch code-reviewer to check my recent changes"
```

The plugin's README lists this agent's output as critical issues (confidence 75-100), important issues (confidence 50-74), specific fixes with file:line references, and project guideline references. The same README also says the agent's filtering only reports high-confidence issues of ≥80.